**A location scout with no upper bound**

A film production company runs an agent on Claude Managed Agents that hunts for shooting locations overnight. Nobody watches it, and the line producer wants assurance that one confused run cannot keep spending until morning.

A Managed Agents session budget gives that assurance: it is a hard dollar stop on the session. The amount is expressed in cents, so "500" means $5, a detail worth checking before the first overnight run.

The producer should not expect the typical scouting job to get cheaper. A session budget is a backstop that caps damage and saves no per-task money. The budget control that does reduce cost per task is the task budget, a token allowance that the model sees and paces itself against. That one is advisory, in beta and not available on every current model, so it does not give the hard stop she asked for.